# Code review: computing freshness from `ttlMs` in an MCP client

This review checks a plain TypeScript helper from a Model Context Protocol (MCP) client against SEP-2549, "TTL for List Results", a Final, Standards Track proposal created 2026-04-09. The proposal adds `ttlMs`, a time-to-live that tells a client how long a result such as a `tools/list` response may be considered fresh.

```typescript
function isFresh(result: { ttlMs?: number }, tReceived: number, now: number) {
  const ttl = result.ttlMs ?? 60;
  return now < tReceived + Math.abs(ttl) * 1000;
}
```

**The unit is wrong.** Multiplying by 1000 treats the field as seconds, but `ttlMs` already holds integer milliseconds. The proposal picked milliseconds so that every TTL in MCP shares one unit, and because MCP Tasks has use cases for sub-second TTLs.

**The fallback is wrong.** When the field is absent, clients SHOULD assume `0`, meaning immediately stale, and rely on their own caching heuristics or notifications. That backward-compatibility rule matches how clients behaved before the proposal.

**`Math.abs` hides a bad value.** A negative integer SHOULD be ignored and handled as 0, not flipped into a positive lifetime.

```typescript
function isFresh(result: { ttlMs?: number }, tReceived: number, now: number) {
  const ttl = result.ttlMs === undefined || result.ttlMs < 0 ? 0 : result.ttlMs;
  return now < tReceived + ttl; // all values in milliseconds
}
```

**Callers need a way around the cache.** A misconfigured or malicious server could send an excessively long TTL and leave stale data in place longer than desired. SEP-2549 considers the risk minimal because the TTL is a hint that a client can ignore, re-fetching when it suspects a change. The client should handle unexpected values gracefully.

SEP-2549 is a historical record of the accepted design, and the current MCP specification holds the authoritative requirements.